**Which turns of a migrated conversation are sensitive to history edits**

When a conversation started on Claude Opus 5 and continues on Claude Fable 5.1, an edit to earlier history endangers only the `thinking` blocks that Claude Fable 5.1 itself wrote. The inherited Claude Opus 5 blocks stay valid even if something before them changed. The reason is that those older blocks hold no record of the conversation that Claude Fable 5.1 could compare with the current request. That comparison is the Claude API's prefix check, so in such a conversation it can fail only on blocks produced after the migration.